To confirm that a multiple-choice math item has just one answer a student could defend, Claude argues for each option, wrong answers included: one typed line per choice making its best case from the question stem and figure alone, followed by a count of the cases that hold up. Dismissing an option only because it differs from the answer key is treated as a silent failure of the check. The notes belong in `/tmp/verify_notes.md` rather than `$OUTPUT_DIR`. This procedure is Gate A of k12-check-for-understanding, a skill in Anthropic's repository anthropics/k12-teacher-skills.